`permission_policy` is the setting on a Claude Managed Agents tool that governs whether its calls evaluate to `ask`, the outcome in which the client must allow or deny the call. With `always_ask`, a call evaluates to `ask`. With `auto`, it evaluates to `ask` when the server reached no determination about it.

```ts
permission_policy: { type: 'always_ask' } // call evaluates to ask
permission_policy: { type: 'auto' }       // ask when the server reached no determination
```